**Q: Does Claude in Slack only do something when a person tags it? I was hoping it could run things on a timetable or keep an eye on a channel.**

Tagging is not the only mode. Claude Tag, which brings Claude into a team's Slack workspace, supports both scheduled jobs and channel watching. Those two capabilities match what you describe: scheduled jobs for work on a timetable, and channel watching for keeping an eye on a channel. The guide on claude.com is titled "Scheduled jobs and channel watching." For the broader shift from one-off requests to work that Claude Tag runs on its own, see the 10-minute Claude Academy tutorial "Best practices for using Claude Tag."